Recruiters who keep their hiring work in Teamtailor and want to discuss it in a conversation with Claude can add a plugin from the Claude marketplace. Jobs, candidates, pipelines and todos become subjects of chat. The connection uses the Teamtailor account the person already has and respects the permissions of their user. In the marketplace the plugin is named Teamtailor.